Where an agent's tools execute in Claude Managed Agents (beta) is decided when the environment is created. An environment whose config has `type: "cloud"` spins up containers in Anthropic's infrastructure. A team that wants those tools running on infrastructure it operates picks the other type by passing this in the TypeScript SDK's `client.beta.environments.create` call:

```ts
config: { type: "self_hosted" }
```

This arrangement is called a self-hosted sandbox.